Before recommending a Claude add-on to her group, an engineering manager at a logistics firm wants an inventory of what comes with it. Her developers use MongoDB Atlas for varied work, from data modeling to search, and she needs to see whether their tasks are represented.

The MongoDB Atlas (Managed MCP) plugin in the Claude marketplace includes eight skills:

- `mongodb`, described as the official skill for MongoDB and Atlas
- `mongodb-atlas-stream-processing`, for Atlas Stream Processing workflows
- `mongodb-connection`, for client connection configuration
- `mongodb-natural-language-querying`, for read-only queries and aggregation pipelines from natural language
- `mongodb-qe-size-estimation`, for the storage and memory impact of Queryable Encryption
- `mongodb-query-optimizer`, for query optimization and indexing
- `mongodb-schema-design`, for schema patterns and anti-patterns
- `mongodb-search-and-ai`, for full-text, vector, and hybrid search

She can match each developer's work against these eight names, keeping in mind that the plugin connects only to Atlas clusters.